Chloe allowed npm commands with `--allowedTools` when she started Claude Code, but the helper sessions in their own panes still stop for approval to run npm. She keeps hopping between panes to say yes.

Those helpers are split-pane teammates in an agent team, spawned by her main session, the lead. Claude Code doesn't pass `--allowedTools` to a split-pane teammate, so an action allowed by that flag alone isn't pre-approved there. To approve it ahead of time, Chloe puts the rule under `permissions.allow` in `--settings` when she starts the lead from her shell:

```bash
claude --settings '{"permissions":{"allow":["Bash(npm *)"]}}'
```

The rule applies to the lead and to each split-pane teammate for that session. Agent teams are an experimental Claude Code feature, disabled by default and enabled with `CLAUDE_CODE_EXPERIMENTAL_AGENT_TEAMS=1` in `settings.json` or the environment.